**Q: My team has experienced teachers but no automated grading pipeline. I think we could still use the k12-teacher-skills rubrics by having people score with them. Is that right?**

Yes. Each criterion in the evaluation rubrics of the GitHub repository anthropics/k12-teacher-skills represents one specific aspect of an LLM-generated classroom artifact. The criteria were designed for LLM-as-judge prompts, meaning prompts in which a language model reads the materials and decides whether each criterion is met. The evals README also says that human evaluators can apply the criteria, so your teachers can score materials directly. A third route exists as well: the criteria can be adapted for deterministic scoring. LLM judging is the use the criteria were written for, and human and deterministic scoring are the two alternatives that the README names.